Passengers of a hot-air balloon operator keep asking the booking chat about current conditions. The developer's stopgap fetches the weather for every launch city and pastes all of it into each prompt, even when the question concerns gift vouchers.

Tool use in the Claude Messages API fits better: the request describes a function, and when Claude responds with a `tool_use` block, the caller sends the result back. The first cURL request of such an exchange can send this body to `https://api.anthropic.com/v1/messages`:

```json
{
  "model": "claude-opus-5-6",
  "max_tokens": 16000,
  "tools": [{
    "name": "get_weather",
    "description": "Get current weather for a location",
    "input_schema": {
      "type": "object",
      "properties": {
        "location": {"type": "string", "description": "City name"}
      },
      "required": ["location"]
    }
  }],
  "messages": [{"role": "user", "content": "What is the weather in Paris?"}]
}
```

The tool entry consists of a `name`, a `description` and an `input_schema`, while `messages` holds only the user's question as a plain string.